**Five calls in, two results out. Is my count off?**

I `break` on the first exception while processing Claude's `computer_toolset_20260801` calls in Python.

**Answer:** Five computer `tool_use` blocks should produce five `tool_result` blocks, whether each action succeeded, failed or was skipped. Replace `break` with a `failed` flag, which stops execution while the loop keeps answering. Here `handle_computer_action` is your dispatcher that runs one action:

```python
tool_results = []
failed = False
for block in response.content:
    if block.type != "tool_use" or block.toolset_name != "computer":
        continue
    result = {
        "type": "tool_result",
        "tool_use_id": block.id,
        "toolset_name": "computer",
    }
    if failed:
        result["content"] = "Not executed: an earlier computer action in this turn failed."
        result["is_error"] = True
    else:
        try:
            result["content"] = handle_computer_action(block.name, block.input)
        except Exception as err:
            result["content"] = f"Error: {err}"
            result["is_error"] = True
            failed = True
    tool_results.append(result)
```